**Three Ways to Build AI Skills, Compared**

In the step titled "Scale impact," Anthropic's Enterprise AI Transformation Guide for Life Sciences frames AI training as an investment in people's ability to produce better science with less administrative drag, and it advises against treating training as compliance modules. It then names three approaches: hackathons, peer mentorship and certification programs.

| Approach | How it works | What the guide says about it |
|---|---|---|
| Hackathons (experiential learning) | Teams compete to solve real problems with AI | They bring energy and experimentation that top-down training never achieves |
| Peer learning and mentorship | Experienced users are paired with colleagues just starting out | It runs through regular check-ins, shadowing in real workflows, and problem-solving sessions |
| Certification programs | Competency is validated through real-world assessments | Such assessments are used rather than multiple-choice tests |

The three differ in format. A hackathon is a team competition, and Anthropic's argument for it is that learning happens organically and enthusiasm builds when teams compete on real problems. Mentorship is a pairing between someone with AI experience and someone new to it. Certification has a different purpose from the other two, since its job is to validate competency.

All three are tied to real work: real problems in hackathons, real workflows in shadowing, and real-world assessments in certification. The guide words its recommendations with different force. It tells organizations not to overlook experiential learning, to consider peer learning and mentorship, and that they can also create certification programs.